Documenting a SOX control test means identifying the control, setting out how the test was designed, recording how it was executed, stating a conclusion, and closing with a sign-off that shows names and dates for both the tester and the reviewer. That five-part structure is expected for each control test, according to the testing documentation standards in the audit-support skill, which is part of the finance plugin in Anthropic's knowledge-work-plugins repository.